By-reference tool changes, in beta as `mid-conversation-tool-changes-2026-07-01`, are documented on six platforms. Four are shared with inline tool definitions (`inline-tools-2026-09-15`, which defines a tool inside a message): the Claude API, Claude Platform on AWS, Claude Models on Google Cloud (Anthropic managed) and Microsoft Foundry. The remaining two, Claude in Amazon Bedrock (`bedrock-mantle`) and Google Cloud Vertex AI, are documented for the by-reference beta but not for the inline one.